**Q: My plan is to run molecular dynamics on every shortlisted binder, since that's known to raise the hit rate. Sound right?**

The premise lacks published support, as far as the authors of the binder-gauntlet skill's thresholds reference (anthropics/life-sciences on GitHub) are aware. They state that they know of no published evidence that molecular dynamics improves hit rate beyond the standard confidence and interface filters, such as AlphaFold2 interface pAE (predicted aligned error) and BindCraft's interface-physics checks. Their direction is to use molecular dynamics as a red-flag screen only. The documented gain, roughly an order of magnitude in wet-lab success over physics-only filtering, came from adding AF2-type confidence filtering.